The plan rejection feedback input was added in Claude Code 2.0.57 on December 3, 2025. When a user rejected a plan, this input let them tell Claude what to change. The same release added streaming message support in VS Code, which displayed responses in real time.